A recruiter set up one Zoom interview exactly as she likes it and is tired of rebuilding it by hand. She asks the developer of her agency's scheduling tool whether that meeting can become a reusable starting point, and whether the tool can show the ones she has already saved.

The Templates tag of the Zoom Meetings API does both. The Meetings reference in the Zoom plugin for Claude lists two operations, both on the same per-user path:

```
GET  /users/{userId}/meeting_templates  listMeetingTemplates
POST /users/{userId}/meeting_templates  meetingTemplateCreate
```

POST creates a meeting template from an existing meeting, so her interview serves as the basis. GET lists meeting templates. The developer puts the recruiter's ID in place of `{userId}`, prefixes the base URL `https://api.zoom.us/v2`, and checks the Zoom API Hub page of each operation for its scopes.